Rosa built a custom refund tool for a bike shop's support agent. A teammate later added it to the pre-approved list to speed up testing, and refunds began going out unreviewed. She wants the tool itself to resist that kind of blanket approval.

In the TypeScript Claude Agent SDK, she sets the custom tool's `permission_policy` to `always_ask`. No allow rule then approves its calls, not even an `allowedTools` entry.

The permission mode still matters:

- In `dontAsk` mode, Claude Code denies those calls.
- In `auto`, `plan`, or `bypassPermissions` mode, Claude Code can approve them before the `canUseTool` callback, her app's approval function, runs.

So `always_ask` closes the allow-rule route but not every route. If Rosa needs her callback to review refunds, she shouldn't rely on this setting while the agent runs in one of those three modes.